An engineering lead reviewing dependencies for a bakery's pre-order app labels each one "stable" or "may move." The next row is the Swift package that lets the app's iPhone order assistant reach Claude through Apple's framework.

That row should read "may move." Claude for Foundation Models has beta status on the Claude API. It targets the server-side language model API that Apple's Foundation Models framework gained in the OS 27 betas, and APIs might change during the beta. The surrounding requirements are in the same state: iOS 27, macOS 27, visionOS 27, watchOS 27 and Xcode 27 are all betas.

For the bakery app, the lead can go ahead and build the assistant with `ClaudeLanguageModel`, the package's entry point, and Apple's `LanguageModelSession`. She should also leave time in the schedule to adjust that code if the interfaces change while the beta runs.